**Converting PyTorch Lightning code for NVFLARE**

A developer who has PyTorch Lightning training code and wants it as a federated job in NVIDIA FLARE (NVFLARE) is covered by one of three conversion skills in the NVIDIA FLARE plugin for Claude. That skill uses the Lightning Client API patch, along with local validation and job export, to make the change. Its name is `nvflare-convert-lightning`.